Suppose you interrupt a Claude Managed Agents (beta) session whose agent has started workflow runs (agent-written programs running many agents in the background), and the session then goes idle. That idle cannot be taken as evidence that the job finished. Disregard idles in your completion check until you have sent something new, either a `user.message` or a `user.define_outcome`. From then on, an arriving `session.status_idle` is eligible to mark the end of the work.